**Q: The number of different connectors a user touched on claude.ai looks lower than I expected in our analytics export. What gets left out?**

The field `chat_metrics.distinct_connectors_used_count` in `GET /v1/organizations/analytics/users` counts the distinct claude.ai connectors a user used, and it has two exclusions. Calls whose connector could not be identified are dropped, and so are all calls from organizations with zero data retention.

Over a date range (requests using `starting_date`), the value is also approximate, with typical error under 2%, and it is null on aggregated rows where a distinct count cannot be computed. The number of MCP connector invocations is a separate field, `chat_metrics.connectors_used_count`. Using the endpoint takes a Claude Enterprise plan and an API key with the `read:analytics` scope.